Who asked for what, what did the agent produce, and who approved it? An audit trail that answers those questions forms when every stage of development commits its output to version control for the following stage to read. Such outputs include intent.md, spec.md and plan.md, then the diff with its tests, the PR with its review findings, and the incident record. Anthropic's August 2026 playbook on the AI-native software development lifecycle (SDLC) calls each of these a committed artifact.